**I'm new to the Python Agent SDK. For an old session, can I see how it started, which folder and branch it was on, and whether someone labeled it? I figure the branch is the one I began on.**

All four are properties of `SDKSessionInfo`, the metadata object that `list_sessions()` gives you for each past session:

- `first_prompt` is the first meaningful user prompt in the session.
- `cwd` is the session's working directory.
- `git_branch` is the Git branch at the end of the session. It records where the session finished, which corrects your guess about the starting branch.
- `tag` is the user-set session tag, which you assign with `tag_session()`.

Each one is typed `str | None`, so handle missing values.

```python
from claude_agent_sdk import list_sessions

for s in list_sessions(limit=5):
    print(s.first_prompt, s.cwd, s.git_branch, s.tag)
```